A pottery studio streams wheel demonstrations through a Zoom meeting embedded in its site, and the owner asks her developer for sharper video and a tidy exit when viewers close the tab. The four boolean media options of `client.init()` in Zoom Meeting SDK Web Component View cover both requests. `enableHD` provides 720p video and is the only one that defaults to `true`. For 1080p, `enableFullHD` must be switched on, as it defaults to `false`. `leaveOnPageUnload` performs cleanup when the page unloads, and `patchJsMedia` applies media fixes automatically; each of these starts as `false`.

```javascript
await client.init({
  zoomAppRoot: meetingSDKElement,
  enableFullHD: true,
  leaveOnPageUnload: true,
  patchJsMedia: true,
});
```

The `client` here is the instance returned by `ZoomMtgEmbedded.createClient()`.